**Q: Two things I'd like to control in Claude Code through environment variables: turning off the `ultrathink` keyword, and giving subagents their own effort level. Possible?**

A: Claude Code 2.1.316 added a variable for each:

- `CLAUDE_CODE_DISABLE_ULTRATHINK` turns the `ultrathink` keyword off.
- `CLAUDE_CODE_SUBAGENT_EFFORT` sets the effort level that subagents run at when nothing else names one, instead of inheriting the session's level.

The same release also changed the keyword in VS Code. There, `ultrathink` now runs its turn at `xhigh` effort and shows in a rainbow in the chat box, as it does in the terminal.